**Q: Once the sample server is behind my MCP tunnel, what tool can Claude actually call? And what happens with no arguments?**

There is one tool, `hello`. It takes an optional string `name` that defaults to `"world"`, so a call without arguments returns `Hello, world!`. This is the Python file `hello_server.py` from the MCP tunnels quickstart (research preview on Claude Platform):

```python
from mcp.server import MCPServer

mcp = MCPServer("hello-server")


@mcp.tool()
def hello(name: str = "world") -> str:
    """Say hello to someone."""
    return f"Hello, {name}!"


if __name__ == "__main__":
    mcp.run(transport="streamable-http", host="0.0.0.0", port=9000, stateless_http=True)
```

The `@mcp.tool()` decorator registers the function on the `MCPServer` named `hello-server`. The server uses the `streamable-http` transport on `0.0.0.0`, port 9000, with `stateless_http=True`.